**I named a memory store "User Preferences". Where on disk will my self-hosted Claude Managed Agents sandbox put it, and do I need to tell the agent?**

It lands at `/mnt/memory/user-preferences/`. In a self-hosted environment, the SDK worker (`EnvironmentWorker`, in the Python, TypeScript or Go SDK) downloads every store attached to a session when it claims that session's work item. It authenticates the download with the work item's per-session `secret`. The directory name comes from the store's name, and no field lets you override it.

You don't have to explain the location, because the session's system prompt describes it to the agent. Cloud sessions use the same path. Self-hosted memory stores aren't available on Claude Platform on AWS or Claude Models on Google Cloud (Anthropic managed).